**Can my application change what the agent remembered?**

Yes. Your application can read, edit, or delete anything a Claude Managed Agent saves as memory, using the API. This works because whatever the agent writes to the mounted memory store (a container of text files, visible to the agent at `/mnt/memory/{store-name}`) is stored as a regular memory document that the agent and your code both have access to. The capability ships with the Claude Managed Agents public beta and could change before general availability.